**I'm building a mobile app that shows a user's meetings and webinars together. My hunch is that Zoom's GraphQL API suits this better than REST. Fair?**

That matches the advice in the partner-built Zoom plugin's GraphQL reference (in `anthropics/knowledge-work-plugins`). It lists five cases for choosing Zoom GraphQL over REST, and your app fits at least two: mobile apps where bandwidth matters, and work with interconnected user, meeting and webinar data. The other three are fetching specific fields from complex nested data, making multiple related queries in one request, and prototyping or exploring the API. Zoom GraphQL is in beta and requires signup, and the plugin points to REST when production stability is critical.